**Which URL to give the MCP Inspector for a local test server**

The address to add in the MCP Inspector is the one that the test server writes to stderr, not one guessed from its config. A busy port makes the server move to the next free one. Along with the URL, choose the matching Protocol Era, the setting that separates MCP before the 2026-07-28 revision from MCP as of it. The launcher, executed from the root of the built Inspector repository, is `server-composable.js`:

```bash
node test-servers/build/server-composable.js --config test-servers/configs/logging-modern-http.json
```